**I'm brand new to Claude Managed Agents. What are the main pieces, and how does my app talk to the agent once it's going?**

Start with two objects. An Agent is a persisted configuration that holds the model, the system prompt, tools, MCP servers and skills. A Session is a run that references an Agent. You create the Agent config first and then start Sessions that point to it.

Communication with your app happens through the session and goes both ways. The session streams events back to you, and you send user messages and tool results in. So the Agent describes what the agent is, and the Session is what your application exchanges data with at runtime. Managed Agents is in beta, and the SDK sets the `managed-agents-2026-04-01` beta header automatically on agent and session calls.